On Claude's Team and Enterprise plans, the Memory feature has two controls. Admins control its availability in Organization settings, and memory is off for individual users until they turn it on. This differs from the Free, Pro, Max, and Ultra plans, where the Claude changelog says memory is on by default.